`.addVaultId(...)` on `SessionCreateParams.builder()` attaches a vault to a Claude Managed Agents session in the Anthropic Java SDK's beta namespace. A vault is where credentials for MCP server URLs are stored, and a session can attach one or more vaults. The agent's own MCP server declaration, made with `.addMcpServer(...)`, holds no authentication.

```java
var session = client.beta().sessions().create(SessionCreateParams.builder()
    .agent(agent.id())
    .environmentId(environment.id())
    .asyncTools(BetaManagedAgentsSessionAsyncToolsEnabledParams.builder().build())
    .addVaultId(vault.id())
    .build());
```